Claude's Microsoft 365 connector treats OneDrive and SharePoint files together for work or school accounts: it has no separate setting for either one. Its file search needs Microsoft Graph permissions that cover both storage locations, namely Files.Read.All, Files.ReadWrite.All or Sites.Read.All. These permissions are granted and revoked in Microsoft Entra.